**`skill_id: "xlsx"` for Excel spreadsheets**

`xlsx` identifies Anthropic's Excel Agent Skill, which creates and analyzes spreadsheets. To use it in the Claude Messages API, list it in `container.skills` and enable the code execution tool, which Skills require. This Python SDK request, made with an initialized `client`, asks `claude-opus-5-6` for a sales tracker:

```python
response = client.messages.create(
    model="claude-opus-5-6",
    max_tokens=16000,
    container={
        "skills": [{"type": "anthropic", "skill_id": "xlsx", "version": "latest"}]
    },
    messages=[
        {
            "role": "user",
            "content": "Create a quarterly sales tracking spreadsheet with sample data",
        }
    ],
    tools=[{"type": "code_execution_20260521", "name": "code_execution"}],
)
```